Benedikt, a mobile developer, finished a feature in a temporary side checkout and told Claude Code to leave it and delete it. Claude reported that removal was refused. He then remembered a long test command that had been started in the background in that folder.

The side checkout is a git worktree, and the tool Claude uses to leave one is `ExitWorktree`. Claude Code 2.1.326 (November 16, 2026) changed `ExitWorktree` to refuse removing a worktree while a background subagent or shell command may still be running in it. The check covers work that may be running, not only work known to be running.

There is one exception: the refusal doesn't apply when Claude passes `discard_changes`. Benedikt can let the background test end before asking again, or tell Claude to go ahead with `discard_changes`.